**Q: My Claude Code plugin command makes several dependent MCP calls in a row. I assumed the advice is to start calling tools straight away and collect missing details along the way. Correct?**

No. For this case the plugin-dev toolkit's guide to using MCP (Model Context Protocol) tools describes the "Multi-Step Workflow" pattern, and two steps come before the chain of tool calls. Setup gathers all required information, and Validate checks that the data is complete. Execute, the third step, is where the chain of MCP tool calls runs. Two more steps follow it: Verify confirms that all steps succeeded, and Report gives the user a summary. The full sequence has five steps: Setup, Validate, Execute, Verify and Report.